**Q: Migrating a working Claude integration to Google Vertex AI. It uploads documents first and references them by `file_id`. Anything to watch for?**

That pattern will not carry over. Uploading a file once and referencing it by `file_id` in a Messages API content block is the Claude Files API, and the Files API is not available on Google Vertex AI. Moving to Amazon Bedrock would hit the same wall, because it is not available there either. Before committing to the migration, find every place your code depends on the Files API, such as `client.files.upload` calls in the TypeScript SDK and `document` blocks whose source is `{ type: "file", file_id: ... }`. Those parts cannot rely on the Files API on either platform.